Release notes for a developer-tools company are generated by Claude from commit logs, and an LLM grades each one. A small formatting tweak, bolding the first phrase of every bullet, coincides with a surprisingly large score increase. The engineer wants to check it and leave a warning that colleagues will see.

In the `/claude-api hillclimb` workflow, each tried version of the app is a variant with its own round files. The check is manual: pull a handful of outputs, read them, share them with whoever requested the tuning, and confirm the model-as-judge grader is not simply favoring a surface pattern the change brought in. The concern then goes into that round's `summary.json` as a one-line string named `suspicious`:

```json
{ "suspicious": "Jump may come from the judge favoring bolded bullets" }
```

Stored there, the doubt stays with the variant, and the full report viewer displays it as a warning badge.